On a whiteboard, the architect of a tide-chart app has drawn one arrow labeled "token" from GitHub Actions to the Claude API. A colleague asks who issues it, GitHub or Anthropic, and the architect realizes the drawing cannot answer.

Under Workload Identity Federation (WIF), both do, because two separate tokens are involved.

1. **The identity token.** The workflow run requests it from GitHub's hosted issuer, `https://token.actions.githubusercontent.com`. It is a signed JSON Web Token (JWT) whose claims describe the run.
2. **The access token.** The workflow exchanges the identity token for a short-lived Anthropic access token.

CI jobs call the Claude API with the second one. The GitHub token's role is to be exchanged, and an Anthropic federation rule matches its claims to decide whether that run can authenticate. The corrected diagram needs three arrows: a request to GitHub's issuer, an exchange with Anthropic, and the API call carrying the Anthropic access token.